Events for many customers arrive at one webhook endpoint in a multi-tenant Zoom Marketplace app, so each has to be matched to the right account. The value used for matching is `payload.account_id`, read after the `event` and `payload` fields are pulled from the request body:

```javascript
const { event, payload } = req.body;
const accountId = payload.account_id;
```

No routing happens until the signature has been checked. If `verifyWebhookSignature(req)` fails, the handler replies with status 401 and "Invalid signature". The partner-built Zoom plugin for Claude presents this pattern under "Routing by Account" in its Marketplace Publishing & ISV Guide.